Two years ago, riders of an e-bike rental app never saw it, but the engineers were drowning in trivial review comments, so someone added a line to the reviewer's prompt:

```text
Only report high-severity issues. Be conservative. Don't nitpick.
```

The reviewer now runs on Claude Opus 4.8, and a rounding slip in the per-minute fare went through without a comment.

Those three sentences are the first suspects. Claude Opus 4.8 might follow such instructions more faithfully than earlier models did. It can examine the code just as thoroughly, identify a bug, decide that the bug falls under the bar the prompt set, and leave it out of the report.

To see those findings, the team can replace the line with a request to report every issue, including uncertain and low-severity ones, and filter afterward.